The Box connector, which connects Claude to an organization's content in Box, lets Claude work with supported files in four formats: Word, Excel, PowerPoint and PDF. According to its Claude marketplace listing, Claude preserves details of those files such as formulas, charts and page layout. The listing limits this claim to supported files in those formats.